Deployments in Managed Agents, which run on a schedule, keep running on Claude Models on Google Cloud (Anthropic managed) after their creator's access is revoked. The platform verifies access when the deployment is created and does not verify the creator again for each scheduled run. Two actions stop a deployment: pausing it or archiving it.